During a code review at a publishing startup, Priya notices that a teammate's script for looking up organization members sends a header with a date in it. She asks whether that line is mandatory or whether it was copied in by habit.

The script calls Get User in the Claude API, `GET /v1/organizations/users/{user_id}`, which fetches one member of the organization by ID. The line in question is the `anthropic-version` header. On this endpoint it is an optional header whose value is a string, so Get User doesn't list it as a requirement. Anthropic's curl example for the endpoint does include it, with the value `2026-10-21`:

```bash
curl https://api.anthropic.com/v1/organizations/users/$USER_ID \
    -H 'anthropic-version: 2026-10-21' \
    -H "Authorization: Bearer $ANTHROPIC_API_KEY"
```

Priya approves the change with a note that `anthropic-version` is optional here and that the team's value matches the example.